# Code review: failure handling in a Ruby MCP client

The submission is a Ruby Model Context Protocol (MCP) client modeled on the MCP "Build an MCP client" tutorial. It reads each tool result like this and treats every call that doesn't raise as a success:

```ruby
content = result.dig("result", "content")
```

**Comment 1: read the error flag.** Don't expect a failing tool to raise an exception. Check `isError` on every tool result and forward the value to Claude as `is_error` on the matching `tool_result` block.

```ruby
content  = result.dig("result", "content")
is_error = result.dig("result", "isError")
```

**Comment 2: keep rescuing exceptions.** The flag check doesn't replace exception handling. Wrap tool calls in `begin`...`rescue`, give meaningful error messages, and handle connection issues gracefully.

**Comment 3: close the transport on every path.** The transport is the client's connection to the server, and it should always be closed when the client is done. Use `begin`...`ensure`, as the tutorial client does, and handle the case where the server disconnects.

```ruby
def cleanup
  @transport&.close
end

begin
  client.connect_to_server(ARGV[0])
  client.chat_loop
rescue => e
  puts "Error: #{e.message}"
  exit 1
ensure
  client.cleanup
end
```

**Comment 4: align name validation with MCP.** The submission also checks tool names. Validating them is allowed, and the check should use the format that MCP specifies. A tool name that conforms to that format should not fail validation by an MCP client, so remove any rule that rejects conforming names.